While writing an internal wiki page for a data pipeline agent, an engineer fills in a table of the Claude features the agent uses. The agent keeps replying during long import jobs. Having seen that this capability qualifies for zero data retention, he is about to tick the HIPAA column as well.

That tick would be wrong. The capability is async tools on the Claude Messages API, and the two statuses are separate. Async tools are eligible for zero data retention (ZDR), with restrictions for Covered Models, but they are not HIPAA eligible. The statuses apply to `/v1/messages` requests that include the wait tool, which Claude calls when it has nothing to do until a result arrives, or tool results with `status: "running"`, which leave a call open. His table should read "Eligible, with restrictions for Covered Models" under ZDR and "Not eligible" under HIPAA.